**Where the browser and computer use SDK toolsets run**

The Python and TypeScript SDKs for the Claude API include two toolset classes. The browser toolset connects Claude to a web browser that you supply, so Claude can navigate, read, and interact with webpages. The computer toolset connects Claude to a desktop through the computer use tool, a set of 17 tools with which Claude receives screenshots and works the mouse and keyboard.

Both toolsets are in beta, and only select models support them. On each supported platform, the API that carries them is the Messages API. Managed Agents does not offer them, so an agent built on these classes sends Messages API requests.

The widest model coverage belongs to four offerings that share one list: the Claude API, Claude Models on Google Cloud (Anthropic managed), Claude Models on Google Cloud (Google managed), and Microsoft Foundry (hosted on Anthropic). That list has fourteen models:

- Fable: Claude Fable 5.2, Fable 5.1, and Fable 5
- Mythos: Claude Mythos 5.2, Mythos 5.1, and Mythos 5
- Opus: Claude Opus 5.6, Opus 5.5, Opus 5, and Opus 4.8
- Sonnet: Claude Sonnet 5.6, Sonnet 5.5, and Sonnet 5
- Haiku: Claude Haiku 5.5

Amazon Bedrock, Claude Platform on AWS, and Microsoft Foundry (hosted on Azure) also carry the beta, but each lists only part of this set. A model that is supported on the Claude API therefore has to be checked again for those three platforms.